`/feedback` is a command you run within Claude Code to report a problem directly to Anthropic. It's one of the suggested steps for issues that the standard troubleshooting fixes don't cover, listed after running `/doctor` for a setup checkup and `/mcp` for MCP server status. Account, billing, and subscription problems follow a different route and go to Anthropic support.